Hana, a product manager at a design agency, likes automatic transcripts but finds it distracting when an extra participant sits in the call alongside the team. She asks her engineers whether the bot has to show up at all. The Linux transcription bot guide in the partner-built Zoom plugin (GitHub repository anthropics/knowledge-work-plugins) describes a bot built with the Zoom Meeting SDK for Linux. That kind of bot joins Zoom meetings as a visible participant, captures raw audio and streams it to a transcription service such as AssemblyAI or Whisper. For invisible bots, the guide names an alternative: Real-time Media Streams, abbreviated RTMS. It links to a related use case file, `real-time-media-streams.md`. Hana's engineers start from that RTMS use case rather than the Meeting SDK design, because she does not want a visible bot.